An onboarding wizard for a marketing-analytics product looks up a new customer right after approval and raises an alert if any capability is still off. One alert cleared by itself shortly afterward, and the on-call developer wonders whether something broke.

A short delay is normal. When a platform has marked a customer for Enterprise Frontier Safeguards (EFS) on Claude Platform and Anthropic approves, all four features in the user profile's `programs.efs.features` usually become `active` within seconds. It can take a few minutes, though. The four are `data_retention_exemption`, `cmek`, `storage`, and `human_review_exemption`.

Instead of alerting on the first read, the wizard can show a waiting message and retrieve the profile again with `GET /v1/user_profiles/{id}`. Allowing a few minutes before alerting matches the expected timing for customers that the platform marked.